Turning the separately answered checklist items for one clinical trial into a readable analysis document and a short trial card is its own job in the Clinical Trial Forecast skill. The instructions Claude follows for it are written as a template with placeholders for the report kind, the indication, the report goal, the NCT id and the worker group titles, and they open like this:

```
You are condensing the item-level analysis of ONE trial into the trial's analysis document and card, for a {{report_kind}} in "{{indication}}" (report goal: {{goal}}).
```

That template is `trial_checklist_condense.md`, kept in the `clinical-trial-forecast/prompts/` folder of the anthropics/life-sciences GitHub repository.